**Surely Google Cloud trails far behind the Claude API on async compaction models?**

It trails by one. For background compaction (beta, header `compact-2026-09-04`), the summarize-while-you-continue form of compaction, Claude Models on Google Cloud (Google managed) lists every model that the Claude API lists apart from Claude Mythos Preview. That gives 17: Claude Fable 5.2, 5.1 and 5; Claude Mythos 5.2, 5.1 and 5; Claude Opus 5.6, 5.5, 5, 4.8, 4.7 and 4.6; Claude Sonnet 5.6, 5.5, 5 and 4.6; and Claude Haiku 5.5. Microsoft Foundry (hosted on Anthropic) has the identical list through the Messages API. The Azure-hosted variant of Foundry is separate and lists fewer models.